An account manager at a software vendor takes a call from a customer whose problem turns out to need the support team. Today she promises someone will be in touch, and the support agent later starts from zero, asking the customer to repeat everything. Her director asks the engineering team whether the handoff can carry the history along.

The blended Phone + Contact Center journey, a scenario in the Zoom Phone skill of the Zoom plugin for Claude, describes that handoff. Phone interactions are routed into Zoom Contact Center workflows, either for follow-up or for escalation, using shared CRM context. Because both sides draw on the same CRM information, the support agent can pick up with what the account manager already knew. The plugin is partner-built and published in Anthropic's knowledge-work-plugins repository on GitHub.